A weekly inventory report in Anthropic's StockPilot workshop has four sections. Stockouts covers items with `on_hand = 0`, Low Stock covers items below their reorder point, and Open POs (purchase orders) and Forecast Risk complete it. Above them stands a title giving the week's date and either a warehouse name or "All Warehouses". This layout is the markdown template of the weekly-report skill in the anthropics/cwc-workshops repository.